Quoting rules in shell scripts keep tripping up the developer of a language-flashcard browser extension. Her GitHub Actions job generates example sentences with the Claude API, and it begins by asking GitHub for a signed token describing the run. She would like to replace the multi-line curl pipeline with the language she uses all day.

Workload Identity Federation (WIF), which exchanges GitHub's OIDC identity token for a short-lived Anthropic access token, can get that token from a JavaScript step. The `actions/github-script` action offers the same capability as the curl request through `core.getIDToken(audience)`:

```yaml
- name: Fetch GitHub OIDC token
  uses: actions/github-script@v8
  with:
    script: |
      const fs = require('fs');
      const token = await core.getIDToken('https://api.anthropic.com');
      fs.writeFileSync('/tmp/gha-jwt', token);
```

The argument is the audience, `https://api.anthropic.com` here, and the last line saves the token to `/tmp/gha-jwt`. The `id-token: write` permission is still needed at the workflow or job level, because GitHub issues tokens only to jobs that request them.